# Pairing session: adding live output to a Java tool runner

*Two developers are working on a program that uses the Claude Java SDK's tool runner, the beta helper that executes tools and drives the request/response loop. It calls `claude-opus-5-6` with a tool named `calculateSum`.*

**Ines:** Right now nothing prints until a turn is complete. Which builder option makes it stream?

**Tomas:** The builder stays as it is. In Java you construct the runner identically either way:

```java
BetaToolRunner runner = client.beta()
    .messages()
    .toolRunner(MessageCreateParams.builder()
        .model(Model.CLAUDE_OPUS_5_6)
        .maxTokens(1024)
        .addUserMessage("What is 15 + 27?")
        .addTool(calculateSum)
        .build());
```

**Ines:** Then the difference must be in the loop. We have `for (BetaMessage message : runner)`.

**Tomas:** Yes. Loop over `runner.streaming()` and the element type changes. You stop receiving `BetaMessage` objects and get a `StreamResponse<BetaRawMessageStreamEvent>` for each turn.

**Ines:** So the loop variable is a container of events rather than the answer.

**Tomas:** That is how streaming works on the tool runner generally. Every iteration hands you a stream object, and you iterate its events to process the turn's response incrementally.

**Ines:** I'd write `stream.stream().forEach(...)` in the body and be finished.

**Tomas:** One thing is missing. Each `StreamResponse` should be closed after use, and there is a new one every turn. Try-with-resources on the loop variable takes care of it:

```java
for (StreamResponse<BetaRawMessageStreamEvent> stream : runner.streaming()) {
    try (stream) {
        stream.stream().forEach(event -> IO.println("event: " + event));
    }
}
```

**Ines:** The `try` sits inside the `for`, so every turn's stream gets closed before the next pass begins.